A risk rating for each change and a single comment with fixes are what one agent-based reviewer produces for a pull request. It can be started from the command line, or it can run inside GitHub Actions. This reviewer is built on the Claude Agent SDK and is listed in Claude Quickstarts, the anthropics/claude-quickstarts repository on GitHub, as the Pull Request Review Crew.